**Where Claude connectors are available**

*Q: Connectors are a paid, browser-only feature, right? I mostly use the phone app and Claude Code.*

Neither part is right. Web connectors, which link Claude to your apps and services, are open to all users on Claude, Cowork, Claude Desktop and Claude Mobile for iOS and Android. Your phone app is covered.

More broadly, connectors work across Claude, Claude Desktop, Claude Code and the API, and API access goes through the MCP Connector. Claude Code is therefore covered as well.

Desktop extensions have a narrower reach. They are available to all users too, but on Claude Desktop.